A bedtime-story app starts every reply for Claude by ending the conversation with an assistant turn that reads "Once upon a time". On Claude Opus 4.5 the stories arrive, yet the reasoning that the developer requested never shows up. A trial on Claude Sonnet 4.6 is rejected outright.

A final `assistant` message is called prefill, and the Claude API handles it in two ways. Claude 4.6 and later models and Claude Mythos Preview reject it. On other models, such as Claude Opus 4.5 and Claude Haiku 4.5, the API serves a prefilled request with thinking off.

Both symptoms have one fix: remove the trailing `assistant` message. On Claude Opus 4.5 the request can then use thinking through `"type": "enabled"` with its required `budget_tokens`, and Claude Sonnet 4.6 no longer has a prefill to reject.